**How to Make a Vertical Short with Cardboard in Claude**

These steps follow the workflow described in the Claude marketplace listing for Cardboard, an AI video editor used from within a Claude chat.

1. **Bring your material.** Cardboard accepts clips, photos, recordings or a link as the raw input for an edit.

2. **Say what you want.** Describe the video in plain language. The listing says Cardboard can trim a long video to its best moments, convert it into a vertical Reel, Short or TikTok, or pull highlights out of hours of footage, so a request such as "turn this into a vertical Short of the best moments" falls within what it offers.

3. **Use a recipe if you have no starting idea.** Cardboard calls its templates recipes, and it has 50+ of them, covering podcast clips, travel montages, launch videos, product showcases and more.

4. **Watch the result.** Each edit plays directly in the chat.

5. **Refine it.** After choosing a recipe, you can adjust the pacing, the order and the text until the video feels right. If a change turns out badly, undo it; Cardboard lets you reverse any change.

6. **Stop and return when you like.** Projects are stored in your Cardboard account, which means you can resume one in any chat, including a different chat from the one where it began.

7. **Export.** When the edit is done, export it as a 4K MP4.